A museum's education coordinator wants to start a regular note to the director about her team's work. She has not decided whether it should cover a month, a fortnight or a week, or how to divide it up.

The guide to 3P updates in the internal-comms skill, part of Anthropic's anthropics/skills repository on GitHub, settles both questions for that format. A 3P update represents a team's work across a time period, and that period is almost always one week. The update has three sections, which give the format its name: Progress, Plans and Problems. Following the guide, the coordinator would write one note per week. It would cover what her team accomplished, what it plans to do next, and anything that is slowing it down.